The `status` field returned by `POST /v1/organizations/external_keys/{external_key_id}/validate` in the Claude Platform Admin API decides your next step for a customer-managed encryption key (CMEK). With `failure` and an `error` message that says to try again, follow the message and validate once more. With `failure` and any other message, move to CMEK troubleshooting. With `success`, go on to check every workspace that uses the key. Validation tests one workspace at most, and your key management service (KMS) might refuse others, as an AWS key policy that lists workspaces can.